**Review comes before any suggestion to send**

A person should see a generated legal reply before Claude recommends sending it. The order is fixed, with the draft presented for the user's review first and any suggestion to send it coming afterward, and the word "always" leaves no inquiry type exempt. This rule is one of the notes addressed to Claude in the `/legal-response` skill, which produces templated replies to inquiries such as NDA requests and vendor legal questions as part of Anthropic's Legal Productivity Plugin.